**Can I pull the Claude Science desktop app's local files through Org Data Export, or have Custom Data Retention expire them?**

Neither feature reaches those files. The now-closed Claude Science desktop app stores its folders on each member's computer, and Anthropic hosts no copy of them, which puts them outside both Custom Data Retention and Org Data Export. They fall under your own endpoint tooling, handled the same way as local data from any other application.

That doesn't mean Anthropic receives nothing from the app. It does receive some data, including the session transcripts that are available to Enterprise organizations with the Compliance API enabled.